How does an airport shuttle company's engineer know the cleanup is finished? She has deleted the Secrets that belonged to Claude's private link to the dispatch system, and she remembers that the first setup attempt, long ago, failed halfway.

For a Claude Enterprise MCP tunnel on Kubernetes, the check after deleting the Secrets is one listing:

```bash
kubectl -n mcp-tunnel get pods,secrets
```

Nothing from this install should appear. The single exception is renewal pods that stay on Argo CD. If a failed setup Job or its pods are still around, this command removes the Job together with its objects:

```bash
kubectl delete job,sa,role,rolebinding,netpol -n mcp-tunnel \
  --field-selector metadata.name=mcp-tunnel-setup
```

Both commands assume the install name `mcp-tunnel`. With another install name, she substitutes it, and she runs the check on every install using its own cluster context.